**A shell command and a fan-out in the same response**

When one response from `claude-opus-5-6` stops with `tool_use` and asks for both a shell command and a batch of subagents, Anthropic's orchestration mode example (Claude API, Python SDK) replies with a single user message holding two `tool_result` blocks. Each block's `tool_use_id` is the `block.id` of the call it answers. One piece of code builds both, because the handlers return the same pair, output plus error flag:

```python
case "Workflow":
    output, is_error = run_workflow(
        self.model, block.input.get("subtasks", [])
    )
case "bash":
    output, is_error = handle_bash_block(block)
```

The command, written by the model, executes directly on the host without sandboxing.